**An afternoon of failed writes that nothing reports**

Suppose writes to a customer-owned storage bucket stop after one daily check by Anthropic and work again before the next. `status.healthy` keeps its value, and both webhook events might be missed. Watching for objects to arrive while sending requests is one safeguard, and a regular catch-up on missed events is another. Use both alongside `external_storage.failed` and `external_storage.recovered`, the storage events of Claude API organization webhooks (beta).